**Tracking changes to the unified Claude experience setting**

The activity feed of a Claude Enterprise organization keeps a record of changes to the switch that enables the merged chat and Cowork experience. That switch applies to the organization as a whole and sits under Organization settings > Capabilities. Admins looking for the new unified Claude experience there will find it under the label Chat and Cowork unified.